**Archive versus delete for sessions, and does archiving the agent shut them down?**

*One of our Claude Managed Agents sessions is misbehaving. I archived the agent, but the session kept going, and I can't delete it either. What am I missing?*

Archiving an agent leaves its running sessions running. In Claude Managed Agents (beta), a running session also cannot be archived or deleted. Send the `user.interrupt` event first and wait until the session is `idle`.

Then choose between the two operations. Archiving the session preserves its history and blocks new events. Deleting it is permanent and removes the record, the events and the sandbox. Archive while you may still want the history, and delete once you no longer need it.